Your agent gains a new client tool some time after its web fetch settings were written. Do links in that tool's results become fetchable on Claude Platform? They do if `client_tool_results` uses a filter that lists the tools to leave out, since the newcomer isn't on that list. They don't if the filter lists the tools to accept. In the web fetch tool's `url_sources` parameter, the first kind of filter has the type `"except"` and the second has the type `"only"`.